Update API Key is the endpoint in the Claude API's beta organization API for updating an API key. It uses the POST method, with the key's ID in the `{api_key_id}` segment of the path. Retrieve API Key uses the identical path with GET, so the HTTP method is what tells the two endpoints apart.

```
POST /v1/organizations/api_keys/{api_key_id}
```